**I already have a fundraising deck and just want it improved. Does the pitch skill in Presentations & Slides Design - Automations.app only start from scratch?**

It isn't limited to new decks. The skill, pitch-deck-story, is described in the plugin's Claude marketplace listing as able to either build or revise investor pitch decks, so an existing deck is within its stated scope. The listing names six elements that the resulting pitch should have: a coherent proposition, evidence, the market, the business model, milestones and a precise ask. Investor decks also appear among the areas that the listing gives for the 23 skills in Presentations & Slides Design - Automations.app.